**Q: I follow a few crypto protocols and just noticed something called Blockworks in Claude's plugin marketplace. What would it actually let me do?**

The Blockworks plugin brings crypto research and market data from Blockworks into Claude. Its marketplace listing names four kinds of access. You can search research, news and governance documents. You can query datasets on assets, protocols and markets. You can read Blockworks' monitoring coverage of industry developments, and you can read your watchlists. For someone tracking particular protocols, that puts written material such as governance documents alongside protocol datasets, both drawn from Blockworks.